**Comparing the eight tools that connect with Claude Design**

Claude Design, Anthropic's product for building visuals from a description, connects with Adobe, Canva, Gamma, Lovable, Miro, Replit, Vercel, and Wix. The connections let designs, prototypes, and files move between the tools a team already uses. Seven of the eight companies describe their integration on Anthropic's product page, and the claims below are theirs.

| Partner | The partner's description |
|---|---|
| Adobe | Concepts started in Claude can be finished in Adobe Express through the Adobe for creativity connector, covering social posts, presentations, flyers and more. |
| Gamma | Anything designed in Claude can move straight into Gamma, fully editable. Gamma says it built the connection with Anthropic. |
| Lovable | Ideas can be brought to life inside Lovable as production-ready applications. |
| Miro | A concept can land early on Miro's shared canvas, ready for the whole team to refine. |
| Replit | The Claude Design MCP integration lets builders design on-brand apps in Claude Design and then build, refine, and ship them in Replit. |
| Vercel | A polished, on-brand interface can be pushed straight to Vercel to ship. |
| Wix | Claude Design connects to Wix Headless, which gives designers a path to Wix's backend infrastructure. |

Adobe adds a second path for marketers: an idea from Claude Design can become a personalized, on-brand website or email campaign with Adobe Experience Manager and Adobe Journey Optimizer.

By these accounts, Lovable, Replit, Vercel, and Wix lead toward a working product, while Gamma, Miro, and Adobe Express are places to keep editing or refining the work.